The session tool runner for Claude Managed Agents, `client.beta.sessions.events.toolRunner` in the TypeScript SDK, should be used with the latest version of `@anthropic-ai/sdk`. Its job is to run the custom tool calls that are allowed and send back their results. An older runner, however, can run a custom tool call that was denied, which is the reason to update the SDK before relying on it.